`MessagesResponse` is the type that a successful Anthropic Messages API reply is parsed into in the Rust version of the Model Context Protocol (MCP) "Build an MCP client" tutorial. After confirming a success status, the `request_model` helper passes the body text to `serde_json::from_str` and returns the parsed `content` field. The content blocks of Claude's reply come back untouched.

```rust
let parsed: MessagesResponse =
    serde_json::from_str(&body).context("Unable to parse the Anthropic response")?;
Ok(parsed.content)
```